Before an e-learning company installs an agent server on its own machines, the engineering manager asks the lead developer for a link to the terms that cover the software. The server will run a quiz-generation agent, and the developer needs the agreement's exact title for the approval ticket.

The product is self-hosted Claude Managed Agents, in which you host the service (the API, the agent loop, and the storage for agents, sessions, and session history) along with the sandboxes. Its server software is licensed under the "Software License Agreement: Claude Managed Agents Server". Anthropic publishes the agreement at https://www.anthropic.com/legal/self-hosted-managed-agents-license.

The developer puts that title and address in the ticket. Getting the software is a separate step: access to the download is requested through the company's Anthropic account team.